Company research and market research are the stated purposes of three added capabilities: data enrichment, web monitoring and a feature named FindAll. They come from the CLI (command-line) skills of Parallel, a plugin in the Claude marketplace whose base functions are web search, web research and scraping of public pages.